A company that runs one Claude Console organization and one Claude Enterprise organization can read usage and cost data for each through the same API, because it is open to both organization types. In the Anthropic SDKs it appears under `client.beta.organization.analytics`, where the Claude Enterprise Analytics API, a different API, is found as well. The one that works for both is the Usage and Cost Analytics API, reached as `.analytics.usage` and `.analytics.cost`.